**With your own CA or server certificate** is the branch followed by Claude Enterprise MCP tunnel installs that supplied their own certificate authority (CA) or server certificate and are correcting the tunnel ID. An Owner looks for the CA on the correct tunnel's page. A CA that's absent gets added by the Owner. A CA that's revoked there must not be added: replace it, and use its old fingerprint when revoking the unused credentials. Deploying the correct value comes next.